Copied text from Claude Code can contain `U+` codes where invisible characters were present. This comes from version 2.1.353, which began showing invisible characters as such codes and includes them when the text is copied. Third-party providers are the exception, and the change doesn't apply there. A user who wants neither the visible codes nor their presence in copied text sets `CLAUDE_CODE_SHOW_HIDDEN_CHARACTERS=0`.